**Q: I want more clients like my best ones, but cold emails written by software never sound like me. What does Claude offer here?**

Claude's Small Business plugin, available on Pro, Max, Ultra, Team, and Enterprise plans, has a skill for each half of that problem. The `lead-finder` skill finds new prospects that look like your best customers and gives you the right person to contact at each.

The `outreach-composer` skill then covers the writing. It produces outreach and follow-up emails that sound like you and are personalized to each prospect. Its default tools are Apollo or Clay, Gmail or Microsoft 365, HubSpot, and Intuit Mailchimp.